`ugc-compliance-qa` is a review skill in the Claude marketplace plugin UGC Video Ads Skills - Automations.app. According to the plugin's listing, it reviews the script, storyboard, footage or edit of a user-generated content (UGC) video ad. The review looks at truthful claims, endorsements, disclosure, user consent, policy fit and production readiness.